Editors at a newspaper add and retire writing templates throughout the day, and Amara runs the Model Context Protocol (MCP) server that offers them. She wants clients to stop showing yesterday's list during busy periods, yet hold on to it when things are quiet.

The `ttlMs` field in a `prompts/list` result, under MCP specification 2026-07-28, covers both cases. It is the server's cache-lifetime hint in milliseconds, and it behaves differently for zero and for positive numbers.

With `"ttlMs": 0`, the response SHOULD be considered immediately stale, and the client MAY re-fetch every time it needs the result. With a positive number, the client SHOULD consider the result fresh for that many milliseconds, counted from when it received the response. Amara can return 0 while templates change often and a value such as `600000` when the list is stable.